**Is ZDR eligibility judged continuously or at one point in time?**

*A company we've served with zero data retention on the Claude Platform for months is missing from the latest eligibility list file. Wondering if I must move them off today.*

What counts is their status when you first served them with zero data retention (ZDR). An end customer who was eligible at that moment remains eligible after being removed from Anthropic's list, unless Anthropic tells you otherwise. Claude Opus 5.6 has its own reference point: for that model, the end customer must be eligible when you first serve them with ZDR on or after February 1, 2027. If this company uses Claude Opus 5.6, apply that date-specific rule and not just their earlier status.